After moving to a new company account, a developer's sports-scores assistant stops answering altogether. Her code looks through each response for a failed lookup inside the search results, but that handler never fires, because the whole request is being rejected with a message that web search is not enabled.

This symptom points to an organization setting on Claude Platform. When an administrator has disabled the web search tool, a Messages API request that includes the tool fails with a 400 `invalid_request_error` saying web search is not enabled. The failure is not reported as an error code inside a search result, so code that inspects only `web_search_tool_result` blocks misses it.

She should handle the 400 at the request level and ask an administrator to check the Claude Console at platform.claude.com/settings/capabilities. Web search is on for an organization unless an administrator has disabled it there.